**Output token limit and prompt review for Claude Opus 5.6**

Your output token limit and your prompts are both up for review in any Messages API migration to Claude Opus 5.6, regardless of starting model. Revisit the limit you set on output tokens, and reread your prompts with the new model in mind. If a change touches `system` or `tools`, apply it in new conversations. Applying it to a conversation that's already running might require dropping the blocks that fail.